**Reference: Reading the Resend Connector's Tool Names**

Tools in the Resend connector, listed in the Claude marketplace, have hyphenated names that start with a verb and continue with the thing acted on. `cancel-email` cancels an email, and `create-webhook` creates a webhook. The same pattern holds for `add-contact-to-segment`, `compose-broadcast`, `create-api-key`, `create-broadcast` and `create-contact-import`. Three feature areas show how the names line up with capabilities.

**Templates**

```
compose-template
create-template
duplicate-template
```

The full set of operations on email templates is create, list, get, update, publish, duplicate and remove. Composing template content is supported, and placeholders use triple curly braces in the form `{{{VARIABLE}}}`.

**Automations**

```
create-automation
get-automation
get-automation-runs
```

Automations can be created, listed, retrieved, updated and removed, and their runs can be reviewed. Events are the related feature: the connector sends an event to trigger automations for a contact. The definitions of those events can be created, updated and removed.

**Domains**

```
create-domain
create-domain-claim
```

These two names refer to different objects. A sender domain can be created, listed, retrieved, updated, removed and verified, and the connector configures its tracking, its TLS and its sending/receiving capabilities. A domain claim has a shorter list, since the connector can create one and verify it.

The names in these blocks are examples for each area, and the operations described under them are the capabilities that Resend lists for that area.